A bug-fixing agent for a mobile game studio wanders: it tries one patch, reverts it, and tries another. The developer wants better results without a larger bill and wonders when a stronger model's input would matter most.

The Claude advisor tool (beta, type `advisor_20260301`, header `advisor-tool-2026-03-01`) lets a lower-cost executor model consult a higher-intelligence advisor model mid-task. On coding and agent work, it yields higher intelligence at similar cost when it reduces total tool calls and conversation length. Two timings drive that gain:

1. An early first call, made once a few exploratory reads are in the transcript.
2. For difficult tasks, a final call once file writes and test outputs are in the transcript.

For the studio's agent, that means consulting after opening the relevant source files, then again on hard bugs after the patch is written and the tests have run.